**One refund request, several turn bars**

A ticketing platform's agent handles concert refunds and pauses for a staff member's approval. The operations dashboard counts the turn bars in each trace and reports the total as customer requests handled. The number runs higher than the real figure whenever the agent has paused.

The agent uses async tools on Claude Managed Agents, in beta with the header `managed-agents-2026-04-01`. The bars are OpenTelemetry turn spans, and a turn span covers one period of the `running` status, which is not always a whole turn. A turn that goes idle at `requires_action` has more than one turn span. If the refund turn runs, idles at `requires_action`, and then runs again, its two periods of `running` appear as two spans. The developer should treat the span count as periods of `running` and allow several turn spans per turn in the dashboard logic.